Priya, a desktop developer at a training company, has just added in-meeting chat to her Windows C++ app. Her manager now wants captions and breakout rooms, and she worries that each feature means learning a new way of working.

The `zoom-meeting-sdk-windows` skill, part of the partner-built Zoom plugin for Claude in the GitHub repository anthropics/knowledge-work-plugins, says otherwise. Its key insight is that any of the Zoom Windows Meeting SDK's 35+ features can be implemented with one 3-step pattern:

1. Get the controller for the feature.
2. Implement the event listener, the class that receives the feature's callbacks.
3. Register the listener and use the feature.

The skill describes the way every feature works as a singleton plus observer pattern, so the same steps carry over from chat to captions. Priya can read the full explanation in `concepts/sdk-architecture-pattern.md`.